A customer emails to say that a product arrived damaged and wants a full refund, and the business owner forwards the message with only the words "answer this customer." That scenario, with invented names and figures, is the worked example in `reference/examples/respond-refund-request.md`. The file is part of the ticket-deflector skill, which Anthropic publishes within its Small Business plugin in the anthropics/knowledge-work-plugins repository on GitHub.